Fixed instructions and late-arriving ones belong in different places of a Claude API request made from Python. The fixed prompt remains in the `system` argument, marked with `"cache_control": {"type": "ephemeral"}`. The late instruction is added behind the newest user message:

```python
messages = history + [
    {"role": "user", "content": user_message},
    {"role": "system", "content": "Terse mode enabled - keep responses under 40 words."},
]
response = client.messages.create(
    model=MODEL_ID,  # needs support for this feature
    max_tokens=16000,
    system=[{"type": "text", "text": STABLE_SYSTEM, "cache_control": {"type": "ephemeral"}}],
    messages=messages,
)
```

That final entry is a mid-conversation system message. The Anthropic Python SDK sends it without a beta header, and models that lack support reject it with HTTP 400.